Which recommended setting or practice does a Security posture activity concern, and what happened to its attestation? In Anthropic's Compliance API, an `org_security_control_attestation_updated` activity answers with two fields. The setting or practice, called a security control, appears in `control`, with a value like `directory_sync_enabled`. The fate of the attestation, a person's recorded statement about that control, appears in `action`. If the control had no attestation before and one was recorded, the value is `attested`.